`https://auth.example.com/.well-known/oauth-authorization-server/tenant1` is the first address a Model Context Protocol (MCP) client requests for the issuer `https://auth.example.com/tenant1`. It places the well-known segment between host and path, which is called path insertion. Second comes `https://auth.example.com/.well-known/openid-configuration/tenant1`, the OpenID Connect Discovery 1.0 version of path insertion. Third is `https://auth.example.com/tenant1/.well-known/openid-configuration`, where the segment follows the path, known as path appending. This sequence is the priority order that the 2026-07-28 MCP specification says clients MUST use for authorization server metadata discovery when the issuer URL has a path component.